**Q: I've done bookkeeping for years and usually ballpark employer taxes when planning. I assume Claude's payroll-prep skill puts a rough tax estimate on the run sheet too?**

That assumption is mistaken. The payroll-prep skill in Anthropic's Small Business plugin shows employer taxes on the run sheet only when the payroll provider supplies them, and its instruction to Claude is set in bold: "Never estimate the tax figure." The skill's reasoning is that an owner planning cash around an estimated tax number "is being misled by a number that looks precise." When no provider is connected, the sheet marks the tax line as not available and labels the total as gross wages only.